Say `pg_restore` stops with an error while you test a self-hosted Claude Managed Agents backup on Kubernetes. The retry starts from a clean second database: correct the cause, remove the existing one, recreate it with `CREATE DATABASE <database>_restored OWNER <role>;`, and load the backup once more. Removal works the same way when the test ends and the database administrator cleans up. In both cases the statement is `DROP DATABASE <database>_restored;`.